A principal with read-only access on Claude Platform on AWS is not limited to listing files: it can also download their bytes. The reason is that the content route, `GET /v1/files/{id}/content`, shares one IAM action with the metadata route, `GET /v1/files/{id}`, and that action is `GetFile`. The remaining file routes map one to one: `GET /v1/files` to `ListFiles`, `POST /v1/files` to `CreateFile`, and `DELETE /v1/files/{id}` to `DeleteFile`.